# How to turn on Claude Code channels for an organization

Channels, a research preview feature of Claude Code, are MCP servers that push messages, alerts, and webhooks into a running session. Admins govern them with two managed settings that users cannot override. `channelsEnabled` is the master switch: it must be `true` for any channel to deliver messages, and when off it blocks all channels, including those loaded with `--dangerously-load-development-channels`. `allowedChannelPlugins` decides which plugins can register after the switch is on.

**Step 1: enable channels.** Pick one of two routes. Someone with the Owner role can use **Organization settings > Claude Code > Channels** on claude.ai. Alternatively, set `channelsEnabled` to `true` in managed settings.

**Step 2: decide whether the default plugin list fits.** With nothing more configured, any plugin on the Anthropic-maintained allowlist can register as a channel. Team, Enterprise, and Console admins can substitute their own list to narrow the official plugins, to approve channels from an internal marketplace, or to do both.

**Step 3: write the list, if you need one.** Every entry gives a plugin and its marketplace:

```json
{
  "channelsEnabled": true,
  "allowedChannelPlugins": [
    { "marketplace": "claude-plugins-official", "plugin": "telegram" },
    { "marketplace": "acme-corp-plugins", "plugin": "internal-alerts" }
  ]
}
```

Keep `channelsEnabled: true` in place, because `allowedChannelPlugins` requires it. Your list replaces Anthropic's and does not extend it, so this example permits Telegram and `internal-alerts` but not Discord or iMessage.

**Step 4: tell users to opt in.** Each user still selects channels per session with the `--channels` flag.